Retrieve first, then act: a platform's webhook handler on Claude Platform bases its decision on the customer's user profile, whose `programs.efs` (`Programs.Efs` in C# and Go) may be more recent than the notification. The profile to fetch is the one named in `data.user_profile_id`, and a deleted profile shows up as a 404 error on that request. This routine handles the event for a possible Enterprise Frontier Safeguards (EFS) status change, `user_profile.program_status_updated`, shown in the Claude Console as **Program status updated**.